**Q: Someone told me even SAP has no official MCP for business data, so our old on-prem system with only a SQL database isn't unusual. Does the Claude for Manufacturing plugin see it that way?**

It does. According to the plugin's `custom-connector` skill, SAP and Infor have the largest installed base in manufacturing, and neither has an official MCP for business data. The skill adds that a large share of what actually runs a mid-market plant is on-prem, a decade old, and has a SQL database but no API at all. In its words, "That is not a failure case. It is the normal case." The skill presents itself as what turns "your system isn't supported" into scoped, buildable work with a known ceiling.